Re-engagement of a quiet customer, in the outreach-composer skill of Anthropic's Small Business plugin, takes 3 messages over 4 weeks. Message 1, on day 0, acknowledges the gap honestly and contains no pitch, with a ceiling (maximum length) of 90 words. Message 2, on day +10, says what has changed since, such as a new service, new hours, or a new capability, in up to 80 words. Message 3, on day +28, offers a specific, time-bound reason to come back in up to 70 words.